Reversing the word order of a sentence is the whole job of one example slash command in Anthropic's claude-cookbooks GitHub repository. The sentence to be reversed stands in for the placeholder `$ARGUMENTS` at the end of a one-line prompt addressed to Claude. Here is the complete Markdown file, with its metadata header followed by that prompt:

```markdown
---
name: slash-command-test
description: example of how a slash-command works
---

Reverse the following sentence word wise: $ARGUMENTS
```

This command belongs to the chief_of_staff_agent example in the `claude_agent_sdk` folder, and it is called `slash-command-test`.